Three pitfalls come with the Claude API task budget, the beta token allowance that a supported model sees and paces itself against. First, any value under the documented floor is rejected. Second, a budget that is accepted but very tight can lead to refusal-like behavior. Third, altering the budget partway through a task invalidates the prompt cache. The practice that avoids the third problem is to set the budget on the first request and leave it alone afterwards.